# Letter to a new teammate on the agents project

Welcome aboard. Before you touch our agent harness (the program that runs Claude in a loop and manages its context), here is how long tasks behave.

Claude's latest models, such as Claude Opus 5.6, keep their bearings through extended sessions by working incrementally. They push a few items forward steadily rather than attempting the whole job in one go. You will notice this state tracking most when a task spans several context windows or iterations: Claude works, records where it is, and picks up again in a fresh window.

One habit can work against us. As the context limit draws near, Claude might sometimes begin wrapping up. Our harness compacts context and lets Claude write to external files, much as Claude Code does, so stopping is unnecessary. Claude needs to hear this in the prompt.

We borrowed from Anthropic's sample prompt for such harnesses. It opens by saying the context window "will be automatically compacted as it approaches its limit," which lets Claude continue indefinitely from where it left off. It goes on to ask for three things: save current progress and state to memory before the window refreshes, be as persistent and autonomous as possible, and never artificially stop a task early, however much context remains.

Please also read up on the memory tool. It pairs well with context awareness, the ability of Claude Sonnet 4.5 and Claude Haiku 4.5 to track their remaining context, when handing work from one window to the next.